**Prompt review: asking Claude Cowork for a design spec**

A designer submitted this request, with the kickoff notes in one folder and the Slack export and screenshots elsewhere on the machine:

```
Write up a spec for the checkout redesign.
```

**Comment 1: the structure is unstated.** Listing the sections in order makes the output line up with the review template, so nobody has to reshuffle it afterward.

**Comment 2: decisions have no evidence.** Ask Claude to cite where each decision came from. A quote from Slack keeps reviewers from reopening something that was already settled.

**Comment 3: conflicts aren't mentioned.** An explicit request to flag contradictions brings them up ahead of the review instead of in the middle of it.

**Comment 4: the inputs are scattered.** Move the exported threads, meeting notes and screenshots into one local folder and point Claude at it as the working folder, which is the location Claude reads from and writes the spec back to. Gathering the context in one spot gives all three kinds of material equal weight.

**Suggested revision:**

```
Assemble everything in this folder into a single design spec. Structure it as problem, goals, constraints, proposed solution, open questions, and out of scope. Quote the source for any decision already made and flag anything contradictory.
```

The second sentence answers comment 1, and the third answers comments 2 and 3.

**Follow-up:** this designer writes specs regularly, so creating a project from the working folder is worthwhile. A project keeps the spec template, instructions and memory attached.